`REGISTRY`, `TAG`, and `PLATFORM` are the variables from an existing Kubernetes deployment of self-hosted Claude Managed Agents that the egress gateway install reuses, together with the values files `cma-server-values.yaml` and `cma-values.yaml`. The gateway is the `cma-egress` proxy between sandboxes and the internet. Run its install commands from the top directory of the installed release's archive, with OpenSSL 3.0 or later. If a tool such as Argo CD manages the deployment, disable automated sync, which can undo your changes and restart what you stop. Keep it disabled until everything runs again and the tool's source matches what you deployed.